**The `if block.thinking` guard**

`if block.thinking` is a guard on the thinking case in the printing code of Anthropic's Python tutorial on thinking with tools. A Claude API response in such a loop may mix `thinking`, `text` and `tool_use` blocks, and `match block.type` routes each kind. The guard skips thinking blocks that have no text.

```python
for block in response.content:
    match block.type:
        case "thinking" if block.thinking:
            print(f"[thinking] {block.thinking}")
        case "tool_use":
            print(f"[tool_use] {block.input['id']}")
        case "text":
            print(f"[text] {block.text}")
```